Customer bucket and key setup is an Enterprise Frontier Safeguards (EFS) onboarding task that applies only when the customer holds their own key and bucket. The platform carries it out for that customer. Its place in the sequence is right after the step of waiting for Anthropic's approval, which itself follows checking eligibility and creating and marking the customer's user profile.